**A forgotten SQL session stands in the way of an upgrade**

An analyst at a car-rental company left a transaction open in the database behind its self-run agents. Now a Kubernetes upgrade hangs, and one line keeps appearing in the log of the migration (the schema change that precedes server startup).

In self-hosted Claude Managed Agents, a repeating `a migration still waits for {lock}` or `the database ended a migration's wait for {lock}` means that another transaction is blocking the migration. Let it finish if you can, since ending it throws away its uncommitted work.

If the analyst's work can be lost, end the transaction:

```sql
SELECT pg_terminate_backend(<pid>);
```

Take the `pid` from the log line. When the line has none, use `pg_blocking_pids(pid)` on the waiting migration's row in `pg_stat_activity`. Run `helm upgrade` again once the migration's Job has finished or failed.